**A written answer from an agent that has tools**

Hana's property-management agent uses tools to look up maintenance tickets. For some follow-up questions she wants a plain written reply with no lookup. Her workaround is to delete the tool list from those requests, but the tool definitions are part of the text she reuses between Claude API calls.

With prompt caching, the stored prefix is read back only while it stays unchanged. She can keep sending `tools` and add `tool_choice={"type": "none"}`. The tool definitions then remain in the cached prefix, and Claude answers in prose instead of calling a tool. In the Python SDK:

```python
r = client.messages.create(
    model=MODEL,
    max_tokens=512,
    system=SYSTEM_PROMPT,
    tools=TOOLS,
    tool_choice={"type": "none"},
    messages=messages,
    cache_control={"type": "ephemeral"},
)
```

`TOOLS` is her usual tool list, and the top-level `cache_control` turns on auto caching, which places a single breakpoint after the last cacheable block. The cache-read count in `r.usage` shows whether later calls hit.